Site reliability engineer Gareth sees his company's MCP authorization server download the same small JSON file from a client's website on every login. A teammate proposes saving each file permanently.

These files are Client ID Metadata Documents: JSON descriptions of a client, hosted at the HTTPS URL that the client uses as its `client_id`. The Model Context Protocol proposal SEP-991, created 2025-07-07, has the authorization server cache a fetched document for future requests, respecting HTTP cache headers. It makes caching a SHOULD and recommends a maximum of 24 hours.

Gareth can therefore store the response from a URL such as `https://app.example.com/oauth/metadata.json`, reuse it as long as its HTTP cache headers allow within that recommended limit, and fetch it again afterward. Permanent storage would ignore those headers. SEP-991 is a Final, historical record, so he should confirm caching rules in the current MCP specification.